Cutting 84% off the time of a typical DRACO task cost 13.3 points of score in Anthropic's tests, while a 47% cut on an internal set of physics problems cost slightly more, at 14.0 points. HLE showed the mildest exchange, with 30% less time for 3.4 points. The time saved and the score lost did not move in step across the three benchmarks. Each result compares Claude Opus 5.5 at `medium` with the same model at `low` on the effort parameter.